Sketching function signatures for a used-car search service, a developer needs to know what arguments arrive when Claude wants to open a dealer's page, click a filter or enter a model name.

With the browser use tool (`browser_toolset_20260801`), each member tool has its own parameters in `input`. `navigate` supplies `url`, and `type` supplies `text`. `left_click` supplies a `target` in one of two forms. It can be an element reference, a label such as `ref_2` produced by `read_page` or `find`; then `target["type"]` equals `"ref"` and the label is in `target["ref"]`. Or it can be a viewport coordinate, read from `target["x"]` and `target["y"]`. A Python stub covering both:

```python
def click(target):
    if target["type"] == "ref":
        return f"clicked {target['ref']}"
    return f"clicked at ({target['x']}, {target['y']})"
```

References let Claude click an element without first locating it in a screenshot, while coordinates come from working with the page visually.